**Stopping a Claude Code subagent from invoking any skill**

To keep a custom subagent in Claude Code from calling skills at all, remove its access to the Skill tool, either by adding `Skill` to `disallowedTools` or by writing a `tools` list without it.

```yaml
disallowedTools: Skill
```

Leaving out the `skills` field will not achieve this. Project, user and plugin skills remain discoverable and invocable through the Skill tool while the subagent runs, because `skills` only governs what is preloaded at startup.